**Upgrade, rollout status and pod listing in a single MCP tunnel command**

Deploying a corrected domain or ID on plain Helm calls for three things in a row: an upgrade that reruns setup, a rollout status check, and a listing of the gateway pods. For a Claude Enterprise MCP tunnel whose server certificate setup issues, `&&` joins them. The chart version and digest are the ones you recorded, and `mcp-tunnel` changes if your install has another name. Hold this `helm upgrade` until the stored domain is removed:

```bash
helm upgrade mcp-tunnel \
  oci://us-docker.pkg.dev/anthropic-public-registry/charts/tunnel:<chart-version>@<chart-digest> \
  -n mcp-tunnel \
  -f values.yaml --set setup.force=true &&
  kubectl -n mcp-tunnel rollout status deployment/mcp-tunnel &&
  kubectl -n mcp-tunnel get pods -l app.kubernetes.io/component=gateway
```